**`hook_definitions`**

`hook_definitions` is an attribute on two Claude Code OpenTelemetry events, `claude_code.hook_execution_start` and `claude_code.hook_execution_complete`. It holds the hook configuration serialized as JSON. Claude Code includes it only when two things are enabled together: detailed beta tracing, and the tool details variable shown here.

```bash
export OTEL_LOG_TOOL_DETAILS=1
```

With only one of the two enabled, the events are logged without `hook_definitions`.